No SDK accessor, response field or `usage` entry reports how much of an agent's token budget is left on the Claude API. The figure exists, but only the model sees it. It reaches a model such as claude-sonnet-5-5 through a marker injected server-side across the conversation, which is updated as thinking, tool calls and output are generated and as tool results are processed, always for the current agentic loop. This marker is the budget countdown of the beta task budgets feature (header `task-budgets-2026-03-13`).